An employment attorney at a retailer has already written out most of a planned engagement: where the person will sit, whose laptop they will use and how they will be paid. He does not want to type it all again in answer to a questionnaire.

The worker-classification skill in the employment-legal plugin (Anthropic's claude-for-legal GitHub repository) accounts for this. When an attorney provides details upfront, the skill tells Claude to extract what is available, ask only about the gaps and not re-ask for information already provided.

He also does not have to restate where the company has employees or who handles escalations. The skill's first instruction is to load the jurisdictional footprint and the escalation table from the plugin's configuration file:

```
~/.claude/plugins/config/claude-for-legal/employment-legal/CLAUDE.md
```

The plugin's cold-start interview asks which states and countries the company has employees in and builds that escalation table.